A jump in cost after switching a Claude app's model or effort setting can look as though the new configuration is simply more expensive, when the real cause is a prompt cache that quietly stopped working. Checking the cache once at setup will not catch this. The safeguard is to repeat the cache health check following every such decision, and so after every step taken in the model × effort walk.